The chief operating officer of a design agency asks the IT manager for something written that shows how Claude Enterprise is configured, and adds, "Does this mean we're certified?" The manager can download the security center page as a report, which Anthropic intends for sharing with auditors and relevant stakeholders. The security center, in beta as of November 5, 2026, compares the organization's settings with Anthropic's recommended configuration. Its report marks which controls the page checked automatically and which an Owner confirmed, so a reader can tell the two kinds of evidence apart. The answer to the officer's question is no. Anthropic states that the security center is guidance based on its recommendations, "not a certification or a guarantee of compliance with any law or standard."